Every minute, a background job at a veterinary clinic chain asks whether the agent that prepares overnight appointment reminders is still switched on. The developer wrote it so the front-desk dashboard could show a warning, and nearly every check returns the same answer.

That agent runs as a scheduled deployment in Claude Managed Agents (beta, header `managed-agents-2026-04-01`), which starts agent sessions on a cron schedule. The polling job isn't needed, because a deployment emits a webhook event each time its lifecycle changes: when it is paused, unpaused or archived. These are listed as **Deployment events** among the supported webhook event types.

The developer can have the dashboard listen for those events and update the warning as each one arrives. The outcome of each scheduled run comes through webhooks too, under a separate group called **Deployment run events**.